**Changing read status or removing a Zoom Phone voicemail**

An integration that changes whether a Zoom Phone voicemail is marked as read calls the endpoint "Update Voicemail Read Status", and one that removes a voicemail calls "Delete a voicemail". The Zoom plugin for Claude, in its `granular-scopes.md` reference, gives each action its own OAuth scope, offered plain or with an `:admin` or `:master` suffix. The read-status change corresponds to `phone:update:voicemail`, while deletion corresponds to `phone:delete:voicemail`.